Customer eligibility decides how many workspaces a platform company sets up on Claude Platform when it offers Enterprise Frontier Safeguards (EFS). One workspace has EFS turned on. Another is optional, but it becomes necessary ahead of the first customer who doesn't qualify for EFS. Such customers go in a separate workspace where EFS stays off and Anthropic Human Review, in which an Anthropic team examines safety monitoring findings, stays on.